**Q: If I remove a claude.ai import, is the memory it brought gone too?**

Only in part. In Claude Desktop on third-party (3P), you undo an import with **Remove** under **Import history** in **Settings > Import & export**, and that action can't be undone. Imported memory that sits outside projects survives the removal and stays until you delete those notes yourself.

Project notes depend on your version. In Claude Desktop 20.24353.0 or later, **Remove** deletes a project's notes together with the project. On an earlier version the order matters: if you want a project's notes gone, delete them first and remove the import second, because the app stops showing those notes once the import has been removed.